**Q: I assumed the Anthropic Python SDK's browser toolset comes with a working browser and blocks unsafe URLs. Doesn't it?**

It does neither. For `browser_toolset_20260801`, the Python SDK ships no browser driver and no URL policy. It provides the abstract class that your driver, the code that actually controls a browser, subclasses. An example driver for the Chrome DevTools Protocol is in the anthropics/claude-quickstarts repository on GitHub.

The SDK does run the checks that you supply before a call reaches your driver:

1. `url_policy`, on `navigate` calls
2. `file_policy`, on `file_upload` calls
3. `confirm`, on every call, after the policies

What those checks allow is up to you. If you leave `url_policy` unset, `navigate` is not checked at all.